Where a secret gets replaced decides whether a saved reference keeps working. Replaced by a person in claude.ai, the secret comes with a new credential ID, and the former ID answers with `404`. Replaced by an API update, it stays under the ID that you already have. To recover from the first case, list the credentials in the Claude Tag Bundle and read the new `id`. Both the update and the list operation are part of the Claude Tag API, a beta restricted to Claude Enterprise organizations.